**Does more advisor consultation always help Haiku 4.5?**

*A teammate says the coding-oriented advisor prompt for Claude Haiku 4.5 can only help, since more second opinions mean better answers. We want it on our browsing agent too.*

Your teammate's assumption doesn't hold for browsing. With the advisor tool (beta, Claude API), the Haiku executor consults a stronger advisor model, and Anthropic's alternative prompt steers it to do so more readily on coding and write tasks. A close variant of that prompt was also run on an internal browse-comprehension benchmark (n = 1,266), where accuracy dropped by roughly 4 percentage points relative to the tool's built-in default. Haiku 4.5's conservative default call rate already suits research and lookup work, so the alternative block belongs on workloads that are predominantly coding or writing.